cURL users rewrite the URL, the headers, and the body of a request when they leave Claude Models on Google Cloud (Anthropic managed) for Claude Models on Google Cloud (Google managed). SDK users replace the client and keep their Messages API calls, with two exceptions. One is any feature the Google managed offering doesn't support. The other concerns models earlier than Claude 4.6: an ID like `claude-haiku-4-5-20251001` turns into `claude-haiku-4-5@20251001`, because the character before the snapshot date becomes `@`.